An alerting script for a greenhouse-monitoring product should page someone when agent jobs look stuck, but it must never claim a job for itself. The developer wants a permission that allows looking and excludes taking part. On Claude Platform on AWS, that permission is the `GetEnvironment` IAM action. Besides reading a Claude Managed Agents environment itself, it authorizes three read routes for the environment's work:

```text
GET /v1/environments/{id}/work
GET /v1/environments/{id}/work/{work_id}
GET /v1/environments/{id}/work/stats
```

One similar-looking route is left out. `GET /v1/environments/{id}/work/poll` belongs to `ProcessEnvironmentWork`, even though it uses the same method and path prefix. A role holding only `aws-external-anthropic:GetEnvironment` can list work, inspect a single item and read the stats, while polling stays unauthorized. The script should therefore call the list and stats routes and avoid the poll route.